**On AWS, how does the deployment runs request say which workspace I mean? I don't see one in the URL.**

It travels in a header. When you call the beta List Deployment Runs endpoint for Managed Agents on Claude Platform on AWS, at `https://aws-external-anthropic.$AWS_REGION.api.aws/v1/deployment_runs`, Anthropic's example request names the workspace with `anthropic-workspace-id`:

```bash
-H "anthropic-workspace-id: $ANTHROPIC_AWS_WORKSPACE_ID"
```

Store your workspace ID in the `ANTHROPIC_AWS_WORKSPACE_ID` environment variable and add this line next to the SigV4 signing options and the `anthropic-version` and `anthropic-beta` headers. If you omit the `deployment_id` filter, the call lists runs across all deployments in the workspace. Google Cloud (Anthropic managed) handles this differently and puts the workspace ID in the URL path.